Custom Skill upload requirements on Claude Platform include two structural rules for the Agent Skill files you send. One concerns location: `SKILL.md` must be found at the root of the upload, or else at the top of a single folder that encloses everything. The other concerns size: the upload must total under 30 MB, and the measurement uses the uncompressed contents. Compressing the files into a zip archive does not change the figure that counts.